**Which Claude Code mods stop when hooks are turned off**

Mods (plugins with code that registers hooks) fall into three groups in Claude Code: those you installed, those that are your organization's, and those built into the product. The ones you installed stop under `"disableAllHooks": true` from any settings file. Your organization's mods stop only if the value comes from managed settings, where it reaches all installed plugins. Built-in mods are untouched by `disableAllHooks` wherever it is set; to turn one off, use that mod's individual switch.